**I assumed `safeguards_storage` covered everything, Safety Cases included. Is there another Admin API field?**

Yes, `inference_data_privacy.transcripts_storage`. In Enterprise Frontier Safeguards (EFS, beta), `safeguards_storage` matches the Claude Console's **Sealed Safety Data storage**, while `transcripts_storage` matches **Safety Case and Transcript storage**. To send Transcripts and Safety Cases to your Cloud Storage bucket, set `transcripts_storage` to type `external` with the same External Storage `id` (Anthropic's record of your bucket) in the same attach request. In Python:

```python
client = anthropic.Anthropic()
storage = {
    "type": "external",
    "external_storage_id": "estrg_01SDCCSbTxrXDpWc1phhtcfK",
}

client.beta.organization.workspaces.update(
    "wrkspc_01AbCdEfGhJkLmNpQrStUvWx",
    inference_data_privacy={
        "safeguards_storage": storage,
        "transcripts_storage": storage,
        "human_review": {"type": "disabled"},
    },
    betas=["efs-2026-10-01"],
)
```

Transcripts and Safety Cases aren't sealed, so your team can read them.